**`mcp_servers.aws_agentcore_gateway` in `anthropic_beta_bedrock_agent`**

`aws_agentcore_gateway` is the attribute that every `mcp_servers` entry requires in `anthropic_beta_bedrock_agent`, the Anthropic Terraform provider's resource for a Managed Agents agent on Amazon Bedrock. It has two optional fields. `gateway_arn` is the ARN of the gateway, and each server of an agent names a different gateway. `name` is a unique name for the server, 1-255 characters long, which `mcp_toolset` configurations reference.

```terraform
mcp_servers = [{
  aws_agentcore_gateway = {
    gateway_arn = var.gateway_arn
    name        = "example-server"
  }
}]
```